**Q: Since `tabs` has to be the complete list every time, does `state_changes` work the same way for downloads still in flight?**

The two fields behave differently. In the `browser_state` block of Claude's browser use tool (`browser_toolset_20260801`), `tabs` is a full inventory of open tabs, while `state_changes` reports events. It isn't a list of downloads in progress, so each event is sent once. A transfer that is still running, with its start already reported, needs no entry on the current result.

A second rule limits a single block to one entry per `download_id`. When a download starts and finishes inside the same call, you can't send both events, and the block reports only `download_completed`. If a call has nothing to report, omit `state_changes` entirely, because an empty array is rejected.